**Q: Someone on our team redacted an old version of an agent's memory document. I assumed that wipes the version from the history entirely. Is there any trace of it?**

The version stays in the history. Redaction scrubs the stored content of one specific historical version of an agent memory document, but the history still shows that the version existed. The redaction itself appears in the Claude Compliance API's activity feed as `platform_memory_version_redacted`, and you can filter for it:

```http
GET /v1/compliance/activities?activity_types[]=platform_memory_version_redacted
```

Don't confuse it with `platform_memory_deleted`, which records that an agent memory document was deleted, or with `platform_memory_updated`, which records a change to a document's content or path. Results are paginated, so keep requesting pages until `has_more` is `false`.